**Q: We use a 14-day session limit in our Claude Enterprise org, so I assumed I could match it in our Console account. Same options, right?**

No, the lists differ. In a Console account, Shortened session length (the setting that forces a new sign-in after a maximum period) offers 1 day, 3 days, or 7 days. The 14-day and 28-day choices appear only in the Enterprise dropdown, which lists 1, 7, 14, and 28 days. The longest limit a Console Admin can select is therefore 7 days. If you want the same number in both places, 1 day and 7 days are the values that the two lists share.